While preparing a manuscript, a senior author wants to know how far to trust cell type names that a model assigned automatically, and which cells to keep for further analysis.

`scarches_mapping.md`, the scArches reference in the scvi-tools skill of Anthropic's bio-research plugin, ends its scANVI label-transfer workflow with an evaluation step. Confidence here is each cell's highest prediction probability, stored in `obs['prediction_confidence']`.

```python
print(adata_query.obs['predicted_cell_type'].value_counts())

print(f"Mean confidence: {adata_query.obs['prediction_confidence'].mean():.3f}")
print(f"Low confidence (<0.5): {(adata_query.obs['prediction_confidence'] < 0.5).sum()}")

high_conf = adata_query[adata_query.obs['prediction_confidence'] >= 0.7].copy()
```

The code first prints the distribution of predicted cell types and the mean confidence. It then uses two different thresholds. Cells with confidence below 0.5 are counted as low confidence, while the filter keeps cells with confidence of at least 0.7 as the high-confidence set, `high_conf`. A cell that scores 0.6 is therefore not counted as low confidence, yet the filter still drops it.